Why not run every latency lever (caching, model, effort, thinking and the rest) against every other lever and pick the fastest cell of the grid? On any real eval for a Claude API workload, that full cross costs more than anyone can afford. The practical answer is to measure in an ordered series of stages, workload by workload, with later stages building on the best results of earlier ones. This staged design is what the measured search for latency uses.